# Troubleshooting: `user.message` returns 400 after an interrupt

**Applies to:** Claude Managed Agents (beta) sessions with open workflow runs, meaning runs of a dynamic workflow that the agent started and that work in their own threads.

**Symptom:** You sent `user.interrupt`, then a `user.message` asking the agent to stop or continue its runs, and the message was rejected with a 400. Look at why the session is `idle`.

**Idle with `requires_action`**

A tool call is waiting on your client. Calls from a run's threads can remain pending after the interrupt, and every one needs an answer before the message is accepted. Sessions using async tools are the exception, as there the `user.message` is usually accepted. If you no longer want a pending call to happen, the answer depends on its kind:

| Pending call | How to cancel it |
|---|---|
| A call that asks for confirmation | Deny it |
| An allowed custom tool call | Send a result with `is_error` set to `true` and a text in `content` giving the reason |

**Idle with `budget_reached`**

The session has hit its budget. A `user.message` keeps returning 400 until the budget is raised or removed. This blocks a request to stop the runs just as it blocks a request to continue them, so change the budget first in both cases.

**Once the block is cleared**

Send the message again. When you asked for a stop, confirm it by the outcome of each run: a stopped run ends with `result.type: "stopped"`.